An applications engineer at a manufacturing company inherits an agent application on DataRobot. The team has decided that it should run on a different large language model (LLM), and it may also change the way the project connects to that model.

The DataRobot Agent Skills plugin, listed in the Claude marketplace, has a skill for this task: `datarobot-agent-llm-selection`. It is intended for a user who wants to configure LLM integration for a DataRobot agent application. According to its description, it helps with changing the LLM model and with switching between the LLM integrations the project supports. LLM Gateway is one of the integrations it names.

The switch is described as being among integrations that the project supports, so those are the engineer's options. His request could be to change the agent application's LLM model, to move it to LLM Gateway, or both.